**Default values of `limits.max_event_read_bytes` by memory limit**

`limits.max_event_read_bytes` caps how much of one thread's events a self-hosted Claude Managed Agents server reads into memory. Its default depends on the container:

| Container memory limit | Read limit |
| --- | --- |
| None (Docker Compose `cma-server` default) | 512 MiB |
| 6 GiB | 1 GiB |
| 10 GiB | 2 GiB |

For longer sessions, raise the memory limit. Raising only the setting can make the server run out of memory.